The Lifesight connector for Claude has two prerequisites: an existing Lifesight account and access to a populated workspace. Meeting them does not give every user the same results. Lifesight, a marketing measurement platform, states that the insights available depend on the user's models, experiments and connected data sources, so what Claude can report follows from what the workspace contains.